Left without a prompt nudge to finish, Claude Fable 5.1 shows two early-stopping patterns on some turns. In one, it narrates the coming step ("Next, I'll …") and ends the turn without performing it. In the other, it requests approval ("Shall I apply this?") for something the original request already included. The user then has to answer "continue" or "go ahead." That rhythm fits pair programming and other human-in-the-loop work, but it leaves part of the model's long-horizon capability unused.